**Which parts of a `transcripts` entry can be missing?**

*We sent a user profile, but the Safety Case entry has no `user_profile_id`. What else shouldn't I count on?*

Anthropic can leave `user_profile_id` out even when you sent a user profile. In Enterprise Frontier Safeguards (beta on Claude Platform), each entry in a Safety Case file's `transcripts` array also has `item_id`, the `id` of the Messages API response, and `object_key`, the location of that message's Transcript in your bucket.

`object_key` is `null` if Anthropic kept no copy, and the object it names can also be absent. Its folder under `transcripts/flagged/` is the workspace's UUID, such as `4da8b33b-8235-3151-ffb5-1e5cc2230505`, and never the `wrkspc_` ID. When the messages name no workspace, the folder is `default`.